Perseus Vault, a persistent-memory plugin for Claude, has what its marketplace listing calls an agent-first design. The listing ties that label to an entity lifecycle, the stages that stored entities pass through over time. Three mechanisms are named as part of the lifecycle in Perseus Vault: Ebbinghaus decay, auto-promotion and archiving.